A chief financial officer drafts most of her notes with Claude on a tablet between flights. Her company plans to move from Claude Enterprise to Claude Desktop on 3P, the deployment that sends inference through a third-party cloud provider, and IT hasn't thought about how she works.

Claude Desktop on 3P has no Claude mobile app and no claude.ai in a browser. Claude runs only in the desktop app, on macOS and Windows, with Linux in beta, so her tablet workflow doesn't carry over.

During planning, admins should list every user who relies on the Claude mobile apps or on claude.ai in a browser. Executives who work from a phone or tablet are a typical case. For each person listed, the organization decides whether to keep a Claude Enterprise seat.